Explaining an NPS score by following up with detractors and passives, trying out a concept or a price ahead of launch, and qualifying leads through a conversation rather than through form fields are all jobs that an AI interviewer can be given. The listing for Perspective AI, a connector in the Claude marketplace, names each of them as a typical use.